**Sensitivity label blocking: embedded and newly created content**

Sensitivity label blocking is a beta for Claude Enterprise plans that keeps Claude from working with Microsoft 365 content carrying chosen Microsoft Purview labels. For a document, only the document's own label is checked, so content that is linked or embedded in it gets no separate check. The feature also doesn't check content that Claude creates, meaning new files and new emails.